**Is there a Unity example for getting into a Zoom Video SDK session? I only need a starting point.**

Yes. The Zoom plugin, a Claude plugin for planning, building and debugging Zoom integrations, lives at partner-built/zoom-plugin in the anthropics/knowledge-work-plugins repository. Its video-sdk skill includes an example called Unity Session Join Pattern. The example is a single asynchronous C# method that takes a session name and a user name:

```csharp
public async Task JoinVideoSession(string sessionName, string userName)
```

Inside that method, the code obtains a token, initializes the SDK object, joins the session and turns on audio and video. The file is `skills/video-sdk/unity/examples/session-join-pattern.md` within the plugin directory.